`/.well-known/openid-configuration` is the document to edit for split metadata only when the authorization server publishes nothing else. Split metadata is the Claude Enterprise method that lists MCP tunnel hostnames for Claude and another hostname for browsers. The usual target is `/.well-known/oauth-authorization-server`. A path in the new `issuer` changes the location: with `/realms/example`, edit `/.well-known/oauth-authorization-server/realms/example`.